**Field names copied from Python do not match in Go**

A parcel-locker company has services in Go, PHP, Java and C#. An engineer copying the agent's network rules from a Python snippet cannot find the same names in the other client libraries.

The networking fields of a Claude Managed Agents (beta) environment are spelled differently in each SDK:

| Python | Java | PHP | C# | Go |
| --- | --- | --- | --- | --- |
| `allowed_hosts` | `allowedHosts` | `allowedHosts` | `AllowedHosts` | `AllowedHosts` |
| `allow_package_managers` | `allowPackageManagers` | `allowPackageManagers` | `AllowPackageManagers` | `AllowPackageManagers` |
| `allow_mcp_servers` | `allowMcpServers` | `allowMCPServers` | `AllowMcpServers` | `AllowMCPServers` |

For the first two fields, Java and PHP share one spelling while C# and Go share another. The MCP flag has four distinct forms: PHP and Go capitalize `MCP`, whereas Java and C# write `Mcp`. All three fields configure `limited` networking, where the sandbox is restricted to the listed hosts and the two flags open additional access when `true`.